**Who pays for a Slack DM with Claude**

Whether a Slack direct message to Claude lands on a person's account or on the organization depends on the type of DM and on the sender. A group DM always puts the work on the organization's bill. For a one-to-one DM, a connected Claude account decides it: a member with one uses their own account, and a member without one can generate charges for the organization. These are the billing rules for Claude Tag DMs, and one-to-one DMs are handled apart from channels.